**Q: What input does the tab-closing browser tool in the Claude Messages API take?**

It takes one field. The tool is named `close_tab` and belongs to the `browser` toolset of the Claude Messages API. Its input type, `BrowserCloseTabInput`, holds a single string, `tab_id`, which names the tab to close:

```
tab_id: string
```

This differs from other browser tools such as `double_click` and `file_upload`, where `tab_id` is optional and defaults to the active tab when omitted. In `BrowserCloseTabInput` the field is not marked optional, and no default to the active tab is listed for it.